Signing by hand is not the only option when reporting to Anthropic that a Claude user is infringing a copyright: an electronic signature is accepted just as a physical one is. What cannot be skipped is the signature of someone with authority to act for whoever owns the copyright interest. That signature, in either form, is a mandatory part of every written copyright infringement claim that Anthropic receives.